**`member_usage_dashboard_visible` and `member_usage_ring_enabled`**

`member_usage_dashboard_visible` ("Member analytics") reports whether members can see their own spend by product, model, and skill. `member_usage_ring_enabled` ("Usage ring in the message box") reports whether members see a ring in the chat and Cowork message box when they are close to their own usage or spend limit. The ring shows how much of that limit they have used, and the ring setting doesn't apply to the mobile apps. Both Booleans come from the Claude Compliance API endpoint `GET /v1/compliance/organizations/{organization_id}/settings`.